**Academy completion badges compared with Claude certification exams**

A Claude Academy completion badge and a Claude certification exam are two different things. The badge is free, and a learner earns it by passing a course's quizzes on academy.claude.com. The certification exams form a separate program that is paid and proctored. Pearson delivers those exams, and the resulting credential is issued through Credly. Academy does not issue it.